**Q: Third-party HTML rendering inside a Claude chat sounds risky. What isolates it?**

The in-chat views of Claude's interactive connectors, the live apps that some connectors display in a conversation, are secured in several ways:

- They run in sandboxed iframes with strict Content Security Policies.
- All communication between the interface and Claude travels as JSON-RPC messages, which are auditable.
- Servers must predeclare which external domains they need.
- The host can review HTML content before rendering it.

No extra access comes with the view, either. An interactive connector uses the same permissions you granted when you connected the tool.